A trivia-night host app streams Claude's ruling on each team's answer. Its Python code stops reading as soon as it sees "correct" or "incorrect", leaves the stream open, and moves to the next question in the same conversation.

That shortcut needs one more step when the conversation runs on the SDK's message thread helper, available in Python `anthropic` 2.2.0 or later. Message threads are a beta Messages API feature in which the Claude API keeps the conversation for a short time and each request continues from the latest response. When a turn is streamed through the helper, the stream must be read to its end or closed so that the thread is free for the next turn. The trivia app can either consume the remaining text and discard it, or close the stream once it has the ruling. The rule is the same in every SDK language that has the helper.